**When is a host considered to be using a skill?**

*New to MCP skills here. Some rules apply only while the host is "acting on" a skill. When does that start and stop?*

SEP-2640, the MCP Skills Extension proposal (created 2026-04-23, status Final), defines the window precisely. It opens the moment the host application loads the skill's `SKILL.md` instruction file into the model's context. It closes, at the earliest, when that `SKILL.md` leaves context. A host MAY keep the window open longer than that, but it may never close it sooner. For the whole window, the host holds on to the entry from which it loaded the skill, that is, the record with the skill's `uri`, `frontmatter` and `resources`.